A recurring job that must still run after you shut your computer down can't depend on that computer. Claude Code covers this case with cloud scheduled tasks, set up at claude.ai/code/routines. The same option fits when the job should fire in response to a GitHub event or an API call in addition to running on a timetable. The work takes place in the cloud, and by default Anthropic manages that environment.